A newly installed machine may break down with no maintenance record of its own to consult. The way around this is to search the asset itself and then extend the search to other machines of the same model, weighting records that are recent and whose symptoms are similar. This order is set in Step 3 of the Claude for Manufacturing breakdown-diagnosis skill. By the skill's own account, technicians' free-text close-out notes are the most valuable input to the diagnosis and the least used anywhere.